**My reference manual comes after the user's question. Does order matter for caching?**

*I build each Claude request as question first, then a big product manual, because it read more naturally to me.*

Order matters, so reverse it. Prompt caching works on prefixes, and cached content performs best at the beginning of the prompt. Put the manual first and let the changing question follow it.

Good candidates for caching are stable and reusable: system instructions, background information, large contexts like your manual, and tool definitions that you send often.

After the change, keep measuring. Review your cache hit rates regularly and adjust the strategy when needed. In the response's `usage`, `cache_read_input_tokens` counts tokens retrieved from the cache, and `cache_creation_input_tokens` counts tokens written to a new entry.